Per-user figures for the latest hours can be incomplete in the Claude Enterprise Analytics API. Some very recent usage and cost has neither a product nor a user yet, and a report grouped by `product` lists it under `product: null`. The product is filled in by a later data refresh, along with the user where one exists. Until then, two reports leave that activity out: `user_cost_report` and `user_usage_report`.